The orchestrator-subagent pattern, where a lead agent delegates to subagents and synthesizes their results, turns the orchestrator into an information bottleneck, according to Anthropic. When one subagent discovers something relevant to another's work, the information has to travel back through the orchestrator, which must recognize the dependency and route it appropriately. After several such handoffs, critical details are often lost or summarized away.